A data engineer dispatched several tasks one after another, and now and then one of them behaved as if her team's plugins weren't installed. The custom skills were missing, the database MCP server was absent, and nothing came back until that run ended.

The cause was timing. Before Claude Code v2.1.251, a background session (a conversation that runs without a terminal attached) could start while another Claude Code process was refreshing a plugin marketplace, for example a sibling session running the marketplace auto-update. The new session could then begin without any of that marketplace's skills, agents, hooks, and MCP servers and stay that way for its whole run.

Claude Code v2.1.251 kept the marketplace's plugins available in that situation. On that version or later, she can dispatch sessions from agent view (`claude agents`, research preview) while a refresh is under way.